Low effort fell short on the eval for a SQL query optimizer built on the Claude API. Medium effort on the same model tier then cleared the quality floor by one point, and the developer wants to lock it in as the configuration to beat.

A measured frontier-hard eval produced the same sequence in an eval-driven cost search: the entry cell (the highest cost-plausible new-generation tier at low effort) failed the floor, and that tier's medium cell passed by one point. The margin sat inside the noise bar, which is the score swing between repeat runs of one configuration. Such a cell gets a second run before promotion to incumbent, the cheapest passing configuration so far. A lucky pass is the expensive mistake, because the incumbent's cost is used to prune other cells and can remove the true winner. The developer should rerun the medium cell first.